A bakery owner is planning an order form and a short presentation for wholesale buyers. She worries that both will look generic, because she has no feel for choosing colours, fonts or spacing that suit a food business.

Within the Tiniest Cloud plugin for Claude, the component named tiny-design handles this subject. Its description in the Claude marketplace says it covers how apps, websites, dashboards, presentations and forms built for Tiniest Cloud should look and feel. The topics it names include a direction chosen for the product and its industry, palette and type, layout and balance, and motion. Forms and presentations are both on that list, and the industry-based direction speaks to her concern about suiting a bakery. She gets tiny-design by adding the plugin, which also includes the Tiniest Cloud connector and tiny, the component for building and deploying.